**Glossary: the vocabulary of Agent Skill testing**

These terms come up when you build an Agent Skill, a `SKILL.md` file plus optional extra files that Claude reads when a task calls for them.

**Claude A.** The Claude instance that serves as your expert collaborator. It helps you design the Skill's instructions and refine them later.

**Claude B.** A Claude instance with the Skill loaded. It tests the instructions by carrying out real tasks.

**Baseline.** Claude's measured performance without the Skill. Each round of evaluation is compared against it.

**Minimal instructions.** Just enough Skill content to close the gaps you identified and pass the evaluations.

**Iteration.** One pass of running the evaluations, comparing the results with the baseline, and refining the Skill.

**Evaluation.** A test scenario with a simple rubric. Evaluations are the source of truth for measuring how effective a Skill is. One can be expressed as data:

```json
{
  "skills": ["pdf-processing"],
  "query": "Extract all text from this PDF file and save it to output.txt",
  "files": ["test-files/document.pdf"],
  "expected_behavior": [
    "Successfully reads the PDF file using an appropriate PDF processing library or command-line tool",
    "Extracts text content from all pages in the document without missing any pages",
    "Saves the extracted text to a file named output.txt in a clear, readable format"
  ]
}
```

**`expected_behavior`.** The list of rubric statements in that JSON. Each statement describes something a successful run does.

**Evaluation system.** Whatever runs the evaluations. No built-in way to run them currently exists, but you can create your own.